Two drone-inspection companies have merged, and both say they "run Claude on Amazon". One developer must produce a single list of occasions when Anthropic staff viewed report drafts, and she plans to pull it from the cloud account's audit trail for both halves.

The names of the two offerings matter. Access Transparency, the record of human access by Anthropic personnel, covers Claude Platform on AWS. Its `anthropic_access` events are generated within the Compliance API and do not appear in AWS CloudTrail. To read them, the Compliance API must be turned on and her IAM policy must allow `ListComplianceActivities`.

Amazon Bedrock, which the other half uses, is not covered. It is a partner-operated platform, and customers refer to that platform's own transparency controls. Her list from the Compliance API can describe only the Claude Platform on AWS half.